Noor adds her own proxy address to a settings file, opens a local Code tab session in Claude Desktop, and finds that traffic still uses a different address.

One possible reason is the environment that Claude Desktop starts the session with. When it already sets a proxy or TLS variable, such as `HTTPS_PROXY` or `NODE_EXTRA_CA_CERTS`, Claude Code can ignore that variable's value in any settings file. To use her own proxy or certificate value in a local session, Noor adds it to a saved local environment.

An exception applies to proxy variables that her company controls. If the organization deploys a proxy variable and Noor also adds the same variable to a saved local environment, local sessions use the organization's value, and hers doesn't take effect.